FDA safety reporting is the sponsor's responsibility in Anthropic's clinical-trial-protocol skill. For drugs, the sponsor submits IND Safety Reports (21 CFR 312.32); for devices, it submits IDE reports (21 CFR 812.150). The skill gives 7 calendar days for the initial report and 15 days for follow-up when an unexpected related serious adverse event (SAE) is fatal or life-threatening, and 15 calendar days for other unexpected related SAEs. A summary of SAEs goes in the IND/IDE annual report. The skill's output is preliminary and is not regulatory advice.